**Q: MCP server moved to a new URL. Can I just edit the OAuth vault credential in place?**

You can edit the configuration, but the update won't happen in place. In the Anthropic Terraform provider's `anthropic_beta_vault_credential` resource, `auth.mcp_oauth.mcp_server_url` gives the URL of the MCP server that the credential authenticates against. Changing it replaces the resource: Terraform destroys the existing credential and creates it again. The argument is a string and is marked sensitive. It behaves differently from the access token in the same block, where a new `access_token_wo` reaches the API in place once you change `access_token_wo_version`.